**Q: As Owner, I'd like to prepare everything for our MCP tunnel a few days before the engineer starts. Will the setup token still be valid?**

Only if you extend it. In Claude Enterprise, a token made under **Setup tokens** > **Create setup token** on the tunnel's page expires after 1 day by default. Selecting 7 days under **Expires in** gives you the longer window.

Check with the engineer first, though, because you may not need the token. If they use their own server certificate or their own certificate authority (CA), you skip this step, and it's the engineer's job to tell you which case applies. If you do create one, copy it when it appears, since it's shown once, and remember that its holder can add or revoke a CA on the tunnel.